Claude Sonnet 4.6, called on the Claude API with the alias `claude-sonnet-4-6`, carries the lowest version number of the four current Sonnet models. Its token limits are no smaller for that: the context window is 1M tokens and the max output is 128K tokens. Claude Sonnet 5 (`claude-sonnet-5`), Claude Sonnet 5.5 (`claude-sonnet-5-5`) and Claude Sonnet 5.6 (`claude-sonnet-5-6`) have exactly the same two figures.